**Running calls from different session threads in parallel**

By default, the session tool runner and the environment worker in the Anthropic TypeScript SDK handle calls one after another. Concurrency has to be switched on, and it applies to calls that come from different session threads. A number greater than 1 enables it, while `null` removes the limit altogether. The option that takes these values arrived on 2026-12-01 in release 1.16.0 and is named `maxConcurrentCalls`.

```ts
maxConcurrentCalls: null
```